A team translating a large video game script with Claude Fable 5 added a helpful-seeming touch to its harness, the code that runs the agent loop: each turn tells the model how many tokens remain. Late in very long sessions, the agent sometimes proposes starting fresh, offers to write a handoff summary, or cuts its own work short.

The countdown is the likely cause. Claude Fable 5 can occasionally show this context-budget concern in very long sessions, and the most common trigger is a harness that displays a remaining-token countdown to the model. All three symptoms belong to the pattern: suggesting a new session, offering to summarize and hand off, and trimming work. The first move is to take the number out of what the model sees. Where possible, explicit context-budget counts should not be surfaced to Claude Fable 5.